A music-production assistant is moving from Claude Sonnet 4.6 to Claude Opus 5.6. Its long mixing sessions are condensed automatically by the API, and a teammate asks for "the one prompt" that drives those recaps so it can go in the team wiki.

No such universal prompt exists. In threshold compaction, the beta Claude Messages API feature enabled by a `compact_20260112` edit and the `compact-2026-01-12` header, the default summarization prompt varies by model. The wording seen for one model should not be assumed for another.

Two things hold for every default. Claude is told to place the summary inside `<summary></summary>` tags, and to include the information needed to continue the task in a future context window. Those shared points are what the wiki can record. A team that prefers its own text can set the edit's `instructions` string, which replaces the default entirely.